A QA tester checking an image-extraction script sees only the finished Python object at the end. To judge the results, he wants to look at the text Claude actually sent back before LlamaIndex parsed it.

The Claude Cookbook's LlamaIndex multi-modal notebook, published March 8, 2024, created its `MultiModalLLMCompletionProgram` (the LlamaIndex program that parses an image into a Pydantic class) with `verbose=True`:

```python
llm_program = MultiModalLLMCompletionProgram.from_defaults(
    output_cls=TickerList,
    image_documents=image_documents,
    prompt_template_str=prompt_template_str,
    multi_modal_llm=anthropic_mm_llm,
    verbose=True,
)
response = llm_program()
```

`anthropic_mm_llm` is an `AnthropicMultiModal(max_tokens=300)` instance and `TickerList` is the Pydantic class for the trades. When the program was called, it printed the raw JSON answer behind the prefix `> Raw output:`:

```
> Raw output: {
  "fund": "ARKK",
  "tickers": [
    {
      "direction": "Buy",
      "ticker": "TSLA",
      "company": "TESLA INC",
      "shares_traded": 93664,
      "percent_of_total_etf": 0.2453
    }
  ]
}
```

The tester can compare that JSON with the parsed object stored in `response`.